**We're a Microsoft shop and get Claude through Foundry. Does Anthropic have anything for TypeScript there?**

Yes. Microsoft Foundry is one of the platforms that the Anthropic TypeScript SDK supports, and it has a dedicated npm package:

```bash
npm install @anthropic-ai/foundry-sdk
```

That package gives you the `AnthropicFoundry` client, the class for working with Claude on Foundry. It is published under a different name from the main library, `@anthropic-ai/sdk`, whose client is called `Anthropic`. Other platforms follow the same pattern of a package per integration: Amazon Bedrock has `@anthropic-ai/bedrock-sdk`, and Claude Platform on AWS has `@anthropic-ai/aws-sdk` (in beta). For Foundry, the two names to note are `@anthropic-ai/foundry-sdk` and `AnthropicFoundry`.